The founder of a camping gear rental site estimated costs by counting each customer question once. Usage logs show more: a question that triggers a weather lookup has two entries, and the later one has the larger input count.

Input grows across a Claude Messages API tool loop. One answer with a tool call takes two requests, and the second repeats the first before adding to it. The second request is billed for the tool definition, the question, the tool call and the tool result.

Each response reports its count in `usage`. In an example with `claude-opus-5-6` and a single `get_weather` call, the first response showed:

```json
"usage": { "input_tokens": 610, "output_tokens": 74 }
```

The second response showed:

```json
"usage": { "input_tokens": 720, "output_tokens": 41 }
```

Input rose from 610 to 720 tokens. The rental site's estimate should include the usage of both requests for each such question.